"Building AI-native: what three founders bet on and what they'd change" is a session at Code with Claude, run as a discussion among three people from three companies: Varun of Clay, Madhav of Emergent and Shain of CFO Silvia. They talk about the calls that defined their companies. They also cover how they are deciding what to ship next as the frontier keeps moving.